**Q: A colleague told me the Slack plugin for Claude Code comes with a couple of skills on top of its slash commands, one about writing messages and one about searching. Is that right?**

Your colleague has it right. Alongside its five slash commands, the Slack plugin under `partner-built/slack` in Anthropic's knowledge-work-plugins repository includes two skills, each of which supplies guidance for one kind of Slack work.

The first, **slack-messaging**, gives guidance for composing well-formatted Slack messages using mrkdwn syntax. The second, **slack-search**, gives guidance for effectively searching Slack to find messages, files, channels, and people.